**Q: Since srt's `--control-fd` replaces the whole config, I assume I can grant a new writable directory halfway through a run?**

No. The Anthropic Sandbox Runtime's `--control-fd` channel accepts complete config lines while a command runs, but filesystem rules do not change once the command is running. They are already fixed in the macOS seatbelt profile, the Linux bubblewrap argv or the Windows ACEs (access control entries).

Three other things are also locked in. The credential masks were built when the command was wrapped. The running proxy servers captured `network.parentProxy`, and whether TLS is terminated at all, when they started. What a live update can change is limited to settings read per request, such as the domain lists.